**Q: Who can link is set to our organization only, and outsiders are blocked on Claude's approval page. Safe to open it up today?**

That depends on approval. People outside your Claude Console organization see "Can't sign in to" plus your app's name while **Who can link** is limited to your organization, and opening the OAuth app to other people is the fix.

If Anthropic has approved the app, anyone can sign in after a few minutes. Without approval, only test users can sign in until Anthropic approves it, and members of your organization who aren't test users lose sign-in when you open it. You can keep up to 10 of them by adding them as test users in the same save. Signing in with Claude is in beta.